**`permissions.defaultMode` in managed settings**

`permissions.defaultMode` in managed settings sets the starting permission mode for every Claude Code terminal session in an organization. There is one caveat: until a server-managed value is cached, a session may start in another permission mode. As for precedence in terminal sessions, both a managed default and a project default in `.claude/settings.json` override the value a developer keeps in `~/.claude/settings.json`.